A podcast-transcript tagger runs once each morning, sending Claude a transcript together with a description of the JSON shape it wants back. Out of curiosity, its developer asks which parts of yesterday's request still exist on the platform's side today.

The tagger uses structured outputs, the Claude Platform feature that makes Claude's response follow a JSON schema sent with the request. Its Zero Data Retention (ZDR) eligibility is "qualified". The prompts, which here contain the transcripts, are not stored, and Claude's outputs are not stored either. The JSON schema is the only item that is cached, and it is kept for up to 24 hours since its last use. For this tagger, the field names and types of the tag format may therefore remain cached after a run. One more condition belongs to the qualified status: restrictions apply to Covered Models.